**I'm new to this and about to create a few external keys in the Claude API. Can I give each one a readable label so my teammates can tell them apart, and do I have to?**

You can, and it's optional. The beta Create External Key endpoint (`POST /v1/organizations/external_keys`), which registers a key from your key management service as a config for your organization, accepts a `display_name` body parameter. It is a human-friendly name between 1 and 255 characters long, so an empty string is too short.

```json
"display_name": "prod-us-key"
```

If you leave it out, the returned `BetaExternalKey` object still has a `display_name` field, but its value is null. Code that shows these names should be ready for that null.